Lucia runs engineering at a three-person startup and keeps an eye on Claude Code usage. She wants a vulnerability check of the company's codebase but hesitates over how many tokens it will consume.

Her caution fits how the Claude Security plugin works: a codebase scan can cost a lot of tokens, and a scan in her session counts toward her usage. The cost grows with three things, namely the size of the repository, the scan effort (how deep the scan goes), and the model.

Each of these gives her a way to spend less:

* Scan a smaller area by picking one of the focused scopes that the plugin offers.
* Choose `low` scan effort, a quick first look that skips the architecture map.
* Change the model with `/model` before starting the scan.